**REVIEW.md (anthropic-sdk-csharp): ConfigureAwait(false)**

`REVIEW.md` in anthropics/anthropic-sdk-csharp, the official Anthropic SDK for C#, reports as Important an `await` in a library project under `src/` that lacks this call:

```csharp
.ConfigureAwait(false)
```

Three things are left out of the rule: `await foreach`, the `src/Anthropic.Tests` project, and the `examples/` directory. The rule is one of those written for the repository's hand-written code.